While tidying a project folder, a graduate student in hydrology noticed an unfamiliar file under `.claude/` and wondered whether it had anything to do with the repeating task he had launched on his analysis scripts.

The file was `.claude/ralph-loop.local.md`, and it belongs to the Ralph Loop plugin for Claude Code, which repeatedly feeds Claude the same prompt until the work is complete. The plugin's cancel-ralph command treats the presence of this file as the sign that a loop is active. Inside it, the `iteration:` field holds the current iteration number. Cancelling comes down to deleting the file, which the command has Claude do with Bash:

```bash
rm .claude/ralph-loop.local.md
```

Claude reads the iteration number before the deletion, so that it can say how far the loop had run.